**Worked example: an external key update on Claude Platform on AWS**

An administrator calls the beta Update External Key endpoint from Claude Platform on AWS. The target is an external key, meaning a CMEK (customer-managed encryption key) config that is scoped to the organization and that workspaces attach to. On this platform the request is signed with SigV4:

```bash
curl https://aws-external-anthropic.$AWS_REGION.api.aws/v1/organizations/external_keys/$EXTERNAL_KEY_ID \
    -H 'Content-Type: application/json' \
    -H 'anthropic-version: 2026-10-21' \
    --aws-sigv4 "aws:amz:$AWS_REGION:aws-external-anthropic" \
    --user "$AWS_ACCESS_KEY_ID:$AWS_SECRET_ACCESS_KEY" \
    -H "x-amz-security-token: $AWS_SESSION_TOKEN" \
    -H "anthropic-workspace-id: $ANTHROPIC_AWS_WORKSPACE_ID" \
    -d '{"display_name": "prod-us-key"}'
```

`$AWS_REGION` appears twice, in the hostname and in the signing string. The access key ID and secret go in `--user`, and the session token has its own header. Although a workspace ID header is sent, the config being edited belongs to the caller's organization.

The endpoint returns a `BetaExternalKey` object, as in this example 200 response:

```json
{
  "id": "ekey_01SDCCSbTxrXDpWc1phhtcfK",
  "attachment": {
    "type": "attached"
  },
  "created_at": "2024-10-30T23:58:27.427722Z",
  "display_name": "prod-us-key",
  "geo": "us",
  "provider_config": {
    "kms_arn": "arn:aws:kms:us-east-1:111122223333:key/abcd1234-5678-90ab-cdef-000011112222",
    "type": "aws",
    "region": "us-east-1",
    "role_arn": "arn:aws:iam::111122223333:role/anthropic-cmek"
  },
  "type": "external_key",
  "updated_at": "2024-10-30T23:58:27.427722Z",
  "user_profile_id": "uprof_01SDCCSbTxrXDpWc1phhtcfK"
}
```

The name `type` occurs three times here. At the top level it is `"external_key"`, inside `attachment` it is `"attached"`, and inside `provider_config` it is `"aws"`. The rest of the AWS `provider_config` consists of `kms_arn` for the KMS key, `region` (`us-east-1`) and `role_arn` for an IAM role. The object also carries `id`, `display_name`, `geo`, the two timestamps and `user_profile_id`.